`tags` is a map field of the `BetaWorkspace` object returned by the Claude API's beta Create Workspace endpoint (`POST /v1/organizations/workspaces`). It holds user-defined tags as key-value pairs of strings. The keys are chosen by the user, with one restriction: a key may not begin with `anthropic`. The keys and values in this fragment are illustrative.

```json
{
  "tags": {
    "team": "search",
    "environment": "staging"
  }
}
```